**Blocked actions when review verdicts can't be read**

If a session in Claude Desktop on third-party (3P), connected through an LLM gateway, can't read the verdicts from the provider's Auto mode review, actions show as `Blocked`. The user then gets either `Auto mode is unavailable` or `Auto mode’s safety check was unavailable`. An administrator handling this should turn to the Auto mode check results in the diagnostic report, where the row to follow is named `server_unrecognized_result`.